When a wrapper script for a Claude Code self-hosted runner needs a spare file descriptor, such as one to hold a copy of stdin, any number from 6 to 9 is available, including on versions before v2.1.309:

```bash
exec 9<&0
```

Lower numbers are taken. The runner reads activity signals on descriptor 3, and starting with Claude Code v2.1.309 it sets aside descriptors 4 and 5 for the session's child process, so wrappers have to leave those open and untouched. Team and Enterprise plans get self-hosted environments as a public beta.